**The response came back without an answer**

You send `claude-opus-5-6` a support ticket with `{"type": "memory_20250818", "name": "memory"}` in `tools`, and the reply stops at a request to look inside `/memories`. That is expected. The memory tool is client-side, so the listing does not exist until your code produces it. Run the requested operation against your storage, wrap the text in a `tool_result` block, and submit the conversation again so that Claude can continue. The request arrived as a `tool_use` block, and the exchange as a whole is the Claude API's standard tool-use loop.